A report on how your Safety Cases (investigation requests in Enterprise Frontier Safeguards, beta) ended needs more than three categories. Anthropic may have your response, 7 calendar days from `created_at` may have passed without a valid one, or Anthropic may have ended the case early. Those outcomes read `responded`, `window_ended` and `ended_by_anthropic`. A closed file can also give no reason, which shows as a `null` `status.reason`, and Anthropic can introduce new values. When a reason exists, it's found in `status.reason.type`.